Kofi is building a hiking-route assistant in TypeScript with the Claude Agent SDK. His elevation function takes two numbers. He wants Claude to know what each number means, and he would rather not maintain a separate type for the arguments.

A custom tool, meaning a function Claude can call, handles both needs through its input schema. In the TypeScript Claude Agent SDK the input schema is a Zod schema, and the handler's `args` take their types from it. Calling `.describe()` on a field gives that field a description Claude sees.

```typescript
import { tool } from "@anthropic-ai/claude-agent-sdk";
import { z } from "zod";

const getElevation = tool(
  "get_elevation",
  "Get the elevation at a location",
  {
    latitude: z.number().describe("Latitude coordinate"),
    longitude: z.number().describe("Longitude coordinate")
  },
  async (args) => ({
    content: [{ type: "text", text: `Looked up ${args.latitude}, ${args.longitude}` }]
  })
);
```

Inside the handler, `args` is typed as `{ latitude: number; longitude: number }` without any extra declaration from Kofi.